`devexpress-reports-winforms` is the skill in Dx Reporting, a Claude marketplace plugin for DevExpress XtraReports, that integrates DevExpress Reports into WinForms applications. Its description pairs two classes with two tasks. `ReportPrintTool` shows a report viewer or print preview, and `ReportDesignTool` opens the built-in End-User Report Designer.